While rewriting a stock-alert service's provisioning tool from Java into Rust, an engineer carries over the lines that reach Claude Platform's machine-identity settings. Two of the three accessor chains transfer unchanged, and the third needs a rename.

The settings are Workload Identity Federation (WIF) resources in the Claude Admin API. Anthropic's Java and Rust SDKs both reach them through chained method calls. Federation issuers (registered OIDC identity providers) and federation rules (bindings from an issuer to a service account) read the same in both languages:

```
client.organization().federation().issuers()
client.organization().federation().rules()
```

Service accounts, the non-human identities that federated tokens act as, are where the names part:

```
Java: client.organization().serviceAccounts()
Rust: client.organization().service_accounts()
```

Authentication doesn't change with the language. The SDK sends an `org:admin` access token from `ANTHROPIC_AUTH_TOKEN`, or performs the federation exchange itself in an automated workload.